**Q: How do I disable the M365 connector in Claude Desktop for everyone?**

Open the **Microsoft 365** card under **Integrations** on the Claude for Government Config page, clear both **Tenant ID** and **Client ID**, and save the card. Repeat this at each level where the card is set. If it was also filled in at the group scope, for example, clear and save it there too.

The change isn't immediate for running apps. Members who already have Claude Desktop open keep the Microsoft 365 connector until the app relaunches, so some people may still have it for a while after you save.